**Worked Example: A First Cost Basis Run in TRES Finance**

Suppose a user of the TRES Finance plugin for Claude Code types "help me with cost basis", and the organization has neither chosen a strategy nor ever calculated. For a general request of this kind, the plugin's tres-cost-basis skill tells Claude to work through three steps (authenticate, check the strategy, run the calculation) and then show results.

Authentication comes first. Claude is to call `get_viewer` with no arguments, and if the organization is ambiguous, to confirm its name with the user.

Next, the skill has Claude fetch the current strategy. Here the query returns null, so Claude should list all the available costing methods and ask which one to use. An error response would lead to the same question. The user picks FIFO as a single default, and Claude sets it with the strategy update mutation, sending an empty `strategyPeriods` array. Had a valid `defaultStrategy` come back, Claude would have reported it and moved on.

The third step begins with a status check. This organization's status is `ITEM_NOT_FOUND`, and the instruction for that value is to trigger the calculation directly. Other values change the conversation. With `IN_PROGRESS`, Claude says that a calculation is already running and offers to wait. With `DONE`, it shows when the last one finished and asks whether to recalculate or view the existing results.

Once the calculation is triggered, Claude is told to poll the status about every 10 seconds until it reads `DONE`. Per-asset results and financial issues are then shown automatically.